On a provider with no server-side support for refusal fallbacks, a PHP developer can configure the Anthropic SDK client to retry refused `->beta->messages` calls on a second Claude model. That model is identified by the ID the provider itself uses. The setup goes in the `middleware` list of the `requestOptions` given to the client, as an instance of `RefusalFallbackMiddleware`.

```php
use Anthropic\Lib\Middleware\RefusalFallbackMiddleware;

$options = ['middleware' => [new RefusalFallbackMiddleware([['model' => 'claude-opus-4-8']])]];
// give the client requestOptions: $options
```